# Code Review: Test Setup for a Skill Script in Claude Code

The change adds a Python script to the custom skill `render-chart` and a flag for testing it with `claude -p`.

```python
# scripts/render.py
API_KEY = "paste-team-key-here"
```

```markdown
Run `python3 ${CLAUDE_SKILL_DIR}/scripts/render.py`.
```

```bash
--allowedTools "Bash(python3 */render.py *)"
```

**Blocking: the key in `render.py`.** Sharing a skill hands over all of its files, so every recipient would get this key. API keys, passwords, and other credentials have no place in a script or any other skill file. Remove it, and have the instructions tell Claude to use a connector for the outside service, which lets each person sign in with their own account.

**Approved: the line in `SKILL.md`.** Writing the path with `${CLAUDE_SKILL_DIR}` is correct. Claude Code and Cowork swap in the skill's folder at load time. It is text substitution in the skill, not an environment variable.

**Approved in principle: passing `--allowedTools`.** Claude Code executes a skill's script through a Bash tool call, which requires the user's permission. Because `claude -p` cannot pause to ask, the permission has to be granted on the command line.

**Blocking: the wildcard before the file name.** A `Bash()` permission rule is matched against the whole command line, so a wildcard ahead of the path approves more than this one script. Claude runs the script by its absolute path, which means the rule can name that path exactly:

```bash
--allowedTools "Bash(python3 /path/to/my-plugin/skills/render-chart/scripts/render.py *)"
```

With the real absolute path filled in, this version approves `render.py` in that folder and no other script.